**Questions before shipping the bash tool from Go, Java, C# or PHP**

The bash tool is an Anthropic-defined tool in the Claude API through which Claude requests shell commands for your application to run.

**What does the declaration look like in a typed SDK?** Each of these four languages has a dedicated type.

| Language | Code | Package or namespace |
|---|---|---|
| PHP | `tools: [new \Anthropic\Messages\ToolBash20250124()]` | shown inline |
| C# | `Tools = [new ToolBash20250124()]` | `Anthropic.Models.Messages` |
| Java | `.addTool(ToolBash20250124.builder().build())` | `com.anthropic.models.messages` |
| Go | `anthropic.ToolUnionParam{OfBashTool20250124: &anthropic.ToolBash20250124Param{}}` | shown inline |

**Why do none of these take a schema?** The inputs of the bash tool, like those of the text editor tool, are fixed inside the model. There is nothing for you to customize, and passing an `input_schema` is a mistake.

**Once declared, does the command run on Anthropic's machines?** No. Claude's request arrives as a `tool_use` block, your program executes it, and you answer with a `tool_result`. Client-side tools come with no sandbox from Anthropic, so any container or virtual machine for bash is something your team hosts.

**Can the command be trusted because Claude wrote it?** It cannot. Handle it as untrusted model output. Execute it in a container, in a VM, or under a restricted user. Give it a timeout and resource limits, and write each command to a log.

**What happens when a command fails?** Return the error text in a `tool_result` marked as an error, which gives Claude the information to recover:

```json
{"type": "tool_result", "tool_use_id": "...", "content": "<error text>", "is_error": true}
```